For a closer look at what generative AI tools are able to do, across both modalities and surfaces, the learning path to follow is "AI Capabilities and Limitations". The Claude Academy course "Introduction to Claude Cowork" names it among its next steps and describes it as a deeper survey. Prompting and evaluating output are listed under a different path, "AI Fluency: Framework & Foundations".